Late on a Friday, Henrik, a systems administrator at an engineering firm, needs to remove one leftover access group from the firm's Claude Enterprise organization. He has a terminal open and doesn't want to write a program for a single deletion.

One curl command to the Claude API's beta Delete RBAC Group endpoint is enough (RBAC stands for role-based access control). Henrik sets `RBAC_GROUP_ID` to the group's ID and `ANTHROPIC_API_KEY` to his key, then runs:

```bash
curl https://api.anthropic.com/v1/organizations/rbac_groups/$RBAC_GROUP_ID \
    -X DELETE \
    -H 'anthropic-version: 2026-10-21' \
    -H "Authorization: Bearer $ANTHROPIC_API_KEY"
```

`-X DELETE` sets the HTTP method, and the key travels as a Bearer token in the `Authorization` header. Only Claude Enterprise organizations can use this endpoint. If the group was provisioned by an identity provider (source type `"scim"`) and a directory is connected, the API cannot delete it.